**Q: Beginner question: do I have to learn a special schema language to use strict tools with Claude?**

You don't. With strict tool use on the Claude API, the tool's `input_schema` is written in standard JSON Schema format, using familiar keywords such as `type`, `properties`, `enum`, `required`, and `additionalProperties`. There is one caveat: some limitations apply, and only a subset of JSON Schema is supported. Check Anthropic's list of JSON Schema limitations before you set `strict: true` on a tool.

This `input_schema` suits a strict weather tool:

```json
{
  "type": "object",
  "properties": {
    "location": {"type": "string"},
    "unit": {"type": "string", "enum": ["celsius", "fahrenheit"]}
  },
  "required": ["location"],
  "additionalProperties": false
}
```